Request size is the signal that reveals whether a Claude API conversation is really skipping the upload of its history. The byte count of the second request tells a developer if the `thread` field was accepted. From then on, every large request past the opening call is tallied, and the tally is reported next to each latency figure. This matters because a message thread can fall back to a full resend, or be dropped by an SDK helper, with no error raised.